**Q: Inspected the outgoing requests from the Anthropic Go SDK and there's no `traceparent` header on them. Tracer provider is registered. SDK bug?**

Probably not a bug; check your propagator. A propagator is the OpenTelemetry component that writes trace context into request headers, and OpenTelemetry for Go doesn't register one by default. Registering a tracer provider does not supply it. With no propagator, the Anthropic Go SDK sends no `traceparent` header, so the Claude API's spans cannot join your trace.

Add one line next to your provider registration:

```go
otel.SetTracerProvider(provider)
otel.SetTextMapPropagator(propagation.TraceContext{})

client := anthropic.NewClient()
```

`propagation.TraceContext` comes from the package `go.opentelemetry.io/otel/propagation`, and `otel` is `go.opentelemetry.io/otel`.